Priyanka, a backend engineer at a meal-kit startup, has been asked to ship a support agent quickly. She worries about starting from a blank file, about knowing whether her prompts are any good, and about the bill.

On its customer support solutions page, Anthropic describes the Claude Developer Platform as "One platform to build, test, and iterate on your AI deployment," under the heading of getting to production faster. It names three aids for developers, one for each of her worries. Pre-built cookbooks and guides are there to help her build faster. The Workbench is the tool for improving and evaluating her prompts. Prompt caching is what Anthropic points to for optimizing intelligence and cost. She could begin from a cookbook, test and refine her prompts in the Workbench, and then apply prompt caching.